`messages/count_tokens` on the Claude API counts with the tokenizer of whichever `model` the request names. That makes it a tool for measuring tokenizer differences: send one request twice, first with the current model and then with the target, and compare the `input_tokens` values. In the Anthropic Python SDK, for a move from Claude Sonnet 4.6 to Claude Fable 5.2:

```python
import anthropic

client = anthropic.Anthropic()
messages = [{"role": "user", "content": "Hello, Claude"}]

for model_id in ["claude-sonnet-4-6", "claude-fable-5-2"]:
    response = client.messages.count_tokens(model=model_id, messages=messages)
    print(model_id, response.json())
```